**Q: Most of my Claude Opus 5.6 traffic is cache reads. The premium for `inference_geo="us"` only hits regular input and output tokens, right?**

```python
response = client.messages.create(
    model="claude-opus-5-6",
    max_tokens=1024,
    inference_geo="us",
    messages=[{"role": "user", "content": "List the open action items."}],
)
```

**A:** No, cached tokens are included. On Claude 4.6 and later models, Claude Opus 5.6 among them, US-only inference is billed at 1.1x the standard rate in every token pricing category: input tokens, output tokens, cache writes and cache reads. The Python request above runs only on US-based infrastructure and pays that multiplier on all four.

With `inference_geo="global"`, where inference may run in any available geography, standard pricing applies. To see where a call ran, read `response.usage.inference_geo`.